When a person should no longer be able to open a private Claude project or see its content, a member who holds the "Can edit" permission level can cut off their access. On Team and Enterprise plans, for classic projects, that member goes into the project's "Share" menu and finds the person in question. Clicking the role displayed at the right of their name reveals the option to choose, which is "Remove access".